The author of a log-analysis agent wrote a simple rule: if the server has lost the conversation, upload it all again and carry on. For a few conversations that rule fires on every single turn, so each step costs a failed call plus a full upload.

The agent uses message threads (beta, `message-threads-2026-08-12`) on Claude's Messages API. A continue request that returns `thread_not_found` is normally fixed by a replay, which resends your full copy with `thread={"type": "create"}`. When the same code comes back immediately after a replay, the API can't store this conversation, so stop threading it and send it without `thread`.

In Python this takes a `replayed` flag. After a successful create, set `replayed = previous_id is not None`, where `previous_id` is the last response id you held. After a successful continue, set it to `False`. If `thread_not_found` arrives while `replayed` is true, drop the thread.